**Where can error results on calls come from, besides me?**

*Auditing our logs for an async tools session. I count more error results on calls than my service ever sent. What else produces them, and do I need to act?*

Three sources explain the extras in Claude Managed Agents (beta, header `managed-agents-2026-04-01`). The server can close a call, for example at an interrupt, which leaves an error result that you didn't send. A denied call also gets an error result. So does a built-in or MCP call that fails.

The action to take concerns work that your code started for a closed call. Say your service began a long export for a call and the agent was then interrupted: if the export must not continue, stop it in your own code.